To have each Claude Code session launched from one shell print linear text for a screen reader, a user sets an environment variable in that shell. For the choice to carry over to shells opened later, the same line goes into the shell profile. The variable is `CLAUDE_AX_SCREEN_READER`, and the value `1` turns screen reader mode on. PowerShell users run:

```powershell
$env:CLAUDE_AX_SCREEN_READER = "1"
```

Bash and Zsh users run:

```bash
export CLAUDE_AX_SCREEN_READER=1
```